List organization users is the endpoint that supplies the user IDs needed to filter the Compliance API's remote session list (sessions in the cloud) to specific users. The local session list, which covers sessions on users' machines, has no user filter at all. When a Claude Enterprise organization lists sessions organization-wide, there is no prerequisite of this kind, and the Compliance Access Key with `read:compliance_user_data` is sufficient.